The lead-finder skill in Anthropic's Small Business plugin, which builds prospect lists, warns Claude against asking an owner to describe their ideal customer. Its reasoning is that owners describe who they wish they sold to, while the data describes who actually pays, and the gap between the two "is usually the whole insight." The skill's bad example shows the practical cost:

```
Claude: "Who's your ideal customer?"
Owner:  "Mid-size commercial clients, really anyone who values quality."
```

An answer like that produces a search with no usable filters.